**A conversation about putting scripts in an Agent Skill**

Two engineers were planning a PDF Skill for Claude Platform: a folder of instruction files and Python scripts that Claude draws on for form work.

**Ines:** Claude could generate field-extraction code each time. What does shipping our own script gain us?

**Tomas:** Four things. A pre-made script is more reliable than generated code, it gives consistent results across uses, it skips the generation time, and it keeps the code out of context.

**Ines:** Doesn't Claude have to read it first?

**Tomas:** No. If `pdf/forms.md` says to run `python ./extract_fields.py <input.pdf> <fields.json>` from that file's directory, the path refers to `pdf/extract_fields.py`, and Claude can execute it without loading its contents.

**Ines:** Then how does Claude learn how to call it?

**Tomas:** From a "Utility scripts" section. Each entry has the name, a one-line purpose, the exact command and the output format. For `analyze_form.py`, the purpose is "Extract all form fields from PDF," the command is `python scripts/analyze_form.py input.pdf > fields.json`, and the sample output is `{"field_name": {"type": "text", "x": 100, "y": 200}}`.

**Ines:** And when the script hits an error?

**Tomas:** It handles the error itself instead of leaving it to Claude. The principle is "solve, don't defer":

```python
def process_file(path):
    try:
        with open(path) as f:
            return f.read()
    except FileNotFoundError:
        print(f"File {path} not found, creating default")
        with open(path, "w") as f:
            f.write("")
        return ""
    except PermissionError:
        print(f"Cannot access {path}, using default")
        return ""
```

A missing file gets created and an inaccessible one yields a default, whereas a bare `return open(path).read()` would simply fail.